Cheaper cache reads, the charge for prompt tokens served from the prompt cache, figure in two model upgrades on the Claude Platform. In the frontier tier, a lower cache-read price accounts for most of the saving that Anthropic's SWE-bench Pro upgrade measurements found for Claude Fable 5.1. In the Opus line, token prices dropped relative to Claude Opus 5, with cache reads falling most of all, and the model carrying those lower prices is Claude Opus 5.5.